**Q: For a Claude Cookbooks notebook, prerequisites just means the Python version and package list, correct?**

Not quite. The cookbook-audit style guide in anthropics/claude-cookbooks says the Prerequisites & Setup part should state software requirements, for example python >= 3.11 or anthropic>=0.71, and also non-software ones, for example working knowledge of Python or familiarity with RAG architecture. Its template sorts them into three groups:

- **Required Knowledge:** Python fundamentals and a basic understanding of APIs and JSON.
- **Required Tools:** Python 3.11 or higher and an Anthropic API key.
- **Recommended:** familiarity with async/await patterns in Python and basic knowledge of RAG architecture concepts.

The aim is to cover the general requirements a user needs in order to be successful with the project.